**A refusal with no category or explanation: where it shows up**

A bare refusal, one with neither a category nor an explanation, is visible on some idle events and not on others. In Claude Managed Agents (beta) with async tools, a thread that idles with `end_turn` won't report it, while one that idles with `requires_action` will. Until the next model request, further idle events may restate it, and code that tallies refusals must not add one for each. The field to read is `stop_details` (Java and PHP: `stopDetails`; C# and Go: `StopDetails`).